Seven read-only values describe each memory store listed by the public beta Anthropic Terraform provider. Three are times (`created_at`, `updated_at`, `archived_at`), two are identifiers (`id`, `resource_arn`), one is the store's human-readable `name`, and one is the Boolean `created_by_me`. They form the nested schema of the `items` list on the `anthropic_beta_bedrock_memory_stores` data source.

```hcl
data "anthropic_beta_bedrock_memory_stores" "listing" {}

output "names_by_id" {
  value = {
    for s in data.anthropic_beta_bedrock_memory_stores.listing.items : s.id => s.name
  }
}
```